**Sensitive log files on a tight clock**

Sensitive data can end up in the logs captured from a compromised Claude Enterprise MCP tunnel, so the files belong on a safe system. Speed ranks higher, though: the engineer spends no more than 1 minute saving logs, and postpones the copy until after the tunnel stack is stopped if copying would hold up that stop. Additional installs or projects each use a different file name, while the first goes to `~/tunnel-logs.txt`.